# Incident review: four PDFs in one conversation

**Summary.** An internal assistant built on the Claude API used the web fetch tool to read links that employees pasted into a chat. One conversation consumed far more tokens than the team had planned for.

**What happened.** The team had sized the feature around ordinary pages. An average 10 kB webpage comes to about 2,500 tokens, and a large 100 kB documentation page to about 25,000. An employee then pasted links to four research papers, each a PDF of about 500 kB. A file of that size is about 125,000 tokens, so the four together brought roughly 500,000 tokens into the conversation, as much as 200 average webpages.

**Why monitoring missed it.** The alert watched only the fetch counter, which the response reports under `server_tool_use` inside `usage`, as in this example:

```json
{
  "usage": {
    "input_tokens": 25039,
    "output_tokens": 931,
    "cache_read_input_tokens": 0,
    "cache_creation_input_tokens": 0,
    "server_tool_use": {
      "web_fetch_requests": 1
    }
  }
}
```

Four fetches looked harmless. Unlike web search, which has a per-search fee, web fetch on the Claude API comes at no additional cost. The expense lies in the standard token charges for fetched content that becomes part of the context, and the token fields show that amount while `web_fetch_requests` does not.

**Actions taken.**

- The team set web fetch's `max_content_tokens` parameter, which guards against inadvertently fetching large content that would use excessive tokens. The right limit depends on use case and budget, and this team chose one sized for documentation pages.
- The alert now tracks `input_tokens`, `cache_read_input_tokens`, `cache_creation_input_tokens` and `output_tokens` in addition to the fetch count.